**Timeline: the life of one vault in Claude Managed Agents (Ruby SDK)**

A vault holds the credentials that a Managed Agents session uses for MCP servers. Four beta Ruby calls, all under `client.beta.vaults`, take one vault from creation to archive.

**Start.** The application creates the vault with a readable `display_name:` and a `metadata:` hash. The returned `id` has the form `"vlt_01ABC..."`.

```ruby
vault = client.beta.vaults.create(
  display_name: "Alice",
  metadata: {external_user_id: "usr_abc123"}
)
```

**A credential is added.** `client.beta.vaults.credentials.create` receives `vault.id` as its first, positional argument, followed by `display_name: "Alice's Slack"` and an `auth:` hash. For an MCP server that uses OAuth, that hash has `type: "mcp_oauth"`, `mcp_server_url: "https://mcp.slack.com/mcp"`, `access_token: "xoxp-..."`, `expires_at: "2026-04-15T00:00:00Z"` and a `refresh` hash of token-refresh settings. The call returns the `credential` used in the next step.

**The token is replaced.** After a token refresh, for example, the credential is rotated:

```ruby
client.beta.vaults.credentials.update(
  credential.id,
  vault_id: vault.id,
  auth: {
    type: "mcp_oauth",
    access_token: "xoxp-new-...",
    expires_at: "2026-05-15T00:00:00Z",
    refresh: {refresh_token: "xoxe-1-new-..."}
  }
)
```

Two things differ from the create call. The credential ID now stands first, and the vault ID has become the keyword `vault_id:`. The `auth` hash is also shorter: it names the type again and brings the new access token, expiry and refresh token, with no `mcp_server_url`, `token_endpoint`, `client_id`, `scope` or `token_endpoint_auth` in it.

**End.** The vault is archived by ID:

```ruby
client.beta.vaults.archive(vault.id)
```